In Mode 2 (provision trace) of the amendment-history skill, from the commercial-legal plugin of Anthropic's claude-for-legal repository, "Watch items" holds flags, inconsistencies and open questions about the traced clause, with section references. The skill names three common items to check: whether the provision is subject to or carved out of the liability cap, whether its section number shifted across amendments, and whether the amendment language conflicts with another provision.